# Troubleshooting: no option to join the company's Claude Console organization

**Symptom:** A person signs up for the Claude Console, knows that their company has a Console organization, and isn't offered the option to join it.

That option comes from organization discovery, which matches a business email address to a discoverable organization. These are the conditions to check.

**Discovery hasn't been enabled.** The capability is unavailable until an Admin enables it on the Security page.

**The account is an individual account.** Discovery works for Console organization accounts and doesn't apply to individual ones.

**The organization uses single sign-on (SSO).** With SSO enabled, discovery doesn't apply. The existing provisioning settings, including any just-in-time provisioning, stay in effect unchanged. An organization that wants discovery must turn SSO off first.

**The email domain isn't set up.** To allow an additional domain, an Admin clicks "Add domain" under **Domains** on the Security page, verifies the domain, and switches **Discoverable** on.

**The domain isn't eligible.** Personal email domains like Gmail can't be placed on the Domains list, and neither can .edu domains.

## Other routes into an organization

Discovery is one of several ways to join a Console organization. An Admin or an existing member of the organization may send an email invitation. An Admin can also add the person directly from the Members page at platform.claude.com/settings/members.